When an MCP server offers a prompt template that takes inputs, each input needs its own description in the schema. Version 2026-07-28 of the Model Context Protocol gives every such input a mandatory string `name`, plus three fields that may be omitted: a string `title`, a string `description` and a boolean `required`. That shape is called `PromptArgument`, and a `Prompt` lists these objects in its optional `arguments` array. Only `name` has to appear, so this object is already valid:

```json
{ "name": "code" }
```